Anthropic's AI for Science program supported two senior researchers at the Garvan Institute of Medical Research, according to Anthropic's customer Q&A with the Australian institute. They are Professor Joseph Powell and Professor Daniel MacArthur. MacArthur holds a joint base at Garvan and the Murdoch Children's Research Institute. Both were interviewed for the Q&A, Powell on finding drug targets from genomic data and MacArthur on diagnosing rare genetic disorders.